**`memory_sync_interval=10` with `memory_sync_deletions="log_only"`**

`memory_sync_interval=10` and `memory_sync_deletions="log_only"`, given together to the Python `EnvironmentWorker`, make a self-hosted Claude Managed Agents (beta) worker sync its memory stores every 10 s and log deletions without carrying them out. The other SDKs express the same pair in their own units.

```python
EnvironmentWorker(client, environment_id=..., environment_key=..., workdir="/workspace", memory_sync_interval=10, memory_sync_deletions="log_only")
```

TypeScript counts in milliseconds:

```typescript
new EnvironmentWorker({ client, environmentId, environmentKey, workdir: "/workspace", memorySyncIntervalMs: 10_000, memorySyncDeletions: "log_only" })
```

Go takes a duration and a constant as fields of `environments.EnvironmentWorkerOptions`:

```go
MemorySyncInterval:  10 * time.Second,
MemorySyncDeletions: environments.MemorySyncDeletionsLogOnly,
```